A `file_id` from the Claude Files API has three possible homes in a Messages API request: a `document` block, an `image` block or a `container_upload` block. These content block types let the request point to an uploaded file instead of including its content again. For example, a `document` block references a stored PDF like this:

```json
{
  "type": "document",
  "source": {
    "type": "file",
    "file_id": "file_011CNha8iCJcU1wXNR6q4V8w"
  }
}
```

The reference works only when the requested model supports the type of the file.